For each touring production, a theater company opens a Slack channel and runs a small program that brings Claude into it. The program worked for last season's shows but now returns `404` for a revived production whose old channel the stage manager wants to reuse.

The program sends a Set Up Slack Channel request to the Claude Tag API (beta, Claude Enterprise organizations only). That request confirms several conditions first and returns `404` if one isn't met. The developer should check each in Slack:

* The channel is in the workspace.
* The channel isn't archived.
* The channel is visible to Claude's Slack app.
* The workspace has the app installed. If the organization owns the workspace through an Enterprise Grid, the app must be installed on the Grid.

For an old channel brought back into use, the archive condition is the natural place to start.